Spend limits and model settings are the two kinds of controls for managing spend in a Claude Enterprise organization on usage-based billing. Spend limits determine how much can be spent and by whom, and they can be set by group. Model settings shape how many tokens a task uses along the way, and they can be set by custom role. The Owner or Primary Owner role can change spend controls.